**To undo the damage from prompt drift, I planned to restore each Claude conversation's original `system` and `tools` from turn one. Sound?**

That would invalidate thinking you still have. Under preserved thinking on the Claude API, a `thinking` block is checked against the conversation before it. A running conversation's newest thinking was produced after its most recent `system` and `tools`, so going back to an earlier version makes that thinking invalid. Keep sending the versions from the conversation's last successful request. Exceptions remain: a tool removed or instruction changed for safety is appended as a `tool_removal` block or system message, and a secret, injected text or personal data you must delete is removed, along with all thinking blocks.